# Worked example: uploading a PDF through Google Cloud (Anthropic managed)

A developer whose team reaches Claude through Google Cloud (Anthropic managed) wants to store a PDF with the Upload File endpoint, `POST /v1/files`. She sets `ANTHROPIC_GOOGLE_CLOUD_PROJECT` and `ANTHROPIC_GOOGLE_CLOUD_WORKSPACE_ID`, then runs this command with the PDF's path filled in:

```bash
curl https://claude.googleapis.com/v1/projects/$ANTHROPIC_GOOGLE_CLOUD_PROJECT/locations/global/workspaces/$ANTHROPIC_GOOGLE_CLOUD_WORKSPACE_ID/invoke/v1/files \
    -H 'Content-Type: multipart/form-data' \
    -H 'anthropic-version: 2026-10-21' \
    -H "Authorization: Bearer $(gcloud auth application-default print-access-token)" \
    -F 'file=@/path/to/file'
```

Both variables are part of the URL, which places the project before `/locations/global/` and the workspace ID before `/invoke/v1/files`. The bearer token is not stored in a variable. The shell obtains it by running `gcloud auth application-default print-access-token`.

To plan her handling of success, she uses the endpoint's example 200 response. It shows an `id` of `file_011CNha8iCJcU1wXNR6q4V8w`, a `filename` of `document.pdf`, a `mime_type` of `application/pdf`, `size_bytes` of 102400, `type` set to `"file"` and `downloadable` set to `false`, along with the timestamps `created_at` and `expires_at`. Her script records the `id` and logs the other fields.

For failures, the script reads `error.details.error_code` from the response body. The endpoint lists `storage_quota_exceeded`, `organization_on_hold`, `cmek_key_disabled`, `cmek_key_network_blocked` and `claude_code_key_creator_not_member`, and each of them arrives with HTTP status 400. She logs the code so that the five cases can be distinguished. She also adds a fallback branch, because the upload, like any method of the Claude API, can return one of the general HTTP errors.